**Q: Who do I go to with a question about how Claude searches the web? I'm not sure which help page covers it.**

Go to the Online Safety Contacts page in the Claude Help Center, which is the designated place for web search questions and support: https://support.claude.com/en/articles/11174660-online-safety-contacts. Web search is the feature in the Claude apps that lets Claude look up current information on the internet and cite its sources. If what you need is to have content taken down, that request has a different destination. Content removal requests go through the Help Center page titled "Report, block, and remove content from Claude."